**Controlling notebook edits in a directory**

To control Claude Code's changes to the Jupyter notebooks in a particular folder, write a permission rule with a path inside `Edit(...)`. For a folder named `notebooks`, the rule is `Edit(notebooks/**)`. Although the rule is spelled with `Edit`, it reaches the separate built-in tool that changes notebook cells, NotebookEdit, whenever that tool is called on a file in the directory.